Continue, modify or terminate: a recommendation among these three comes from 3-7 independent experts who have weighed benefit-risk, checked the stopping rules and examined unblinded safety and efficacy data. The group draws on clinical, biostatistician and ethicist expertise and is governed by a formal charter. Its meetings, held at a quarterly, semi-annual or annual interval, have open sessions for blinded data and closed sessions for unblinded data. Anthropic's clinical-trial-protocol skill specifies this body in Section 10.6 as the DSMB, or data and safety monitoring board.